An engineering manager is comparing add-ons for his team's Claude Code setup. He wants one that covers more than alerts: it should help wire up a new project, watch it once it is live, and assist when an incident hits. He asks what the Firetiger plugin actually gives his engineers to type.

The Firetiger plugin for Claude Code provides six slash commands that span the observability lifecycle, from setup and instrumentation through active monitoring to incident investigation:

```
/firetiger:setup
/firetiger:instrument
/firetiger:create-agent
/firetiger:monitor-deploy
/firetiger:query
/firetiger:investigate
```

The first two get a project connected and add OpenTelemetry instrumentation. The middle two handle ongoing monitoring, through autonomous agents and deployment tracking on pull requests. The last two are for finding answers: SQL queries over traces, logs and metrics, and a structured diagnosis session.